`schwab-as-list-alerts` is a Schwab tool that gives each alert's subject, type, priority, status, reply type and date. The Schwab read rules in Anthropic's Claude for Financial Advisors plugin say that this is all a read needs. Under those rules, an alert is open when its status is New or when its reply type asks for action. The same rules let Claude use Schwab's service-request status feed, which only reads.